**Q: My understanding is that something like the NY Law Exam doesn't count toward my UBE score. Is that how the claude-for-legal bar prep skill sees it?**

Yes. The `bar-prep-questions` skill in the Law Student plugin of Anthropic's claude-for-legal repository says many Uniform Bar Exam (UBE) states require a separate state law component, and it gives the NY Law Exam and the DC Mandatory Course as examples. It describes these components as pass/fail or supplementary, and not graded into the UBE score.

The skill distinguishes that arrangement from a pure UBE jurisdiction, which administers the three UBE parts (the MBE, MEE and MPT) under one set of rules and tests no state-specific content.